Each editing pass in a manuscript-feedback tool for novelists builds on the chapters and comments that came before it. The founder expects cost and delay to climb as that history accumulates, and she asks her developer to design a layer that avoids reprocessing the same text on every turn.

Because the tool runs on Claude Managed Agents, that layer exists already. Prompt caching is a built-in feature of sessions: tokens from the session's history that repeat are cached, which reduces both processing time and cost. A session is a stateful interaction with a pre-created agent, and the agent loop runs on Anthropic's orchestration layer, so the developer does not have to build the caching.

In practice the developer continues an editing conversation by sending further `user.message` events to its session. The session's `usage` object, which holds cumulative token counts and `list_cost`, shows what has been consumed.